A bakery owner has an idea for a small ordering app but has no developers and no plan to hire any. Lovable is meant for someone in that position: according to Anthropic's Problem Solvers page, it lets anyone build software through conversation, with no engineering team required. The owner would build the app by talking it through.

The page also reports how quickly people took it up. Two months after launch, millions of people were already on the platform. Lovable's co-founder and CEO is Anton Osika, who thinks that moving fast and doing it right are the same job. The page calls partnering with Anthropic central to his bet on trust, with dedicated people embedded in Lovable's work and building together with it.